Honk, the agent Spotify built on the Claude Agent SDK, counts verification among its most important tools, according to Chief Architect and VP of Engineering Niklas Gustavsson. In practice that means it can run CI (continuous integration) builds, and it can run them on both Linux and macOS. Gustavsson singled out macOS as particularly important to Spotify, giving iOS development as the example, because that work needs macOS builds.